The competitive-brief skill in Anthropic's product-management plugin lays out the brief it generates under seven headings. In order, they are Competitor Overview, Feature Comparison, Positioning Analysis, Strengths and Weaknesses, Opportunities, Threats, and Strategic Implications. Claude writes these during step 3 of the skill's workflow, Generate the Brief, after scoping the analysis and doing the research.